`environment_id` has an `_id` suffix and `agent` does not, although both take IDs when the Python SDK creates a Claude Managed Agents (beta) session. `agent` receives `agent.id`, and `environment_id` receives `environment.id`. The session, a running agent instance in that environment, comes back with `session.id`, which is the value later passed to the event stream and send calls.

```python
session = client.beta.sessions.create(
    agent=agent.id,
    environment_id=environment.id,
    title="Quickstart session",
)

print(f"Session ID: {session.id}")
```